A conference-organizing platform already runs most of its Claude Sonnet 4.6 requests at `medium` effort, the recommended level. Three features don't fit the middle: an attendee chat with thousands of short questions, a planner that resolves speaker and room conflicts, and a rare full redesign of a multi-day program.

Effort is the `output_config.effort` setting for how many tokens Claude spends, and each Messages API request can carry its own value. Claude Sonnet 4.6 has a level for each of these cases:

* `low` is for high-volume or latency-sensitive workloads. It suits chat and non-coding use cases that prioritize faster turnaround, like the attendee chat.
* `high` is for complex reasoning and tasks where quality matters more than speed or cost, like the conflict planner. It is also the model's default.
* `max` is for tasks that require the absolute highest capability with no constraints on token spending, like the program redesign.